**Checking whether a security posture attestation holds**

To decide whether a shown attestation currently counts for a control in the Claude Compliance API security posture results, accept two values and reject the rest, including values that the code has never seen. One accepted value is a string. The other is `null`, which only manual controls return and which must not be mistaken for an inactive attestation. The field to test is `attestation.state`, and the string value is `in_force`:

```json
"attestation": {
  "state": "in_force",
  "attested_at": "2026-10-20T15:04:00.220114Z",
  "comment": null,
  "attested_by": null
}
```